**Local proxy or remote proxy for the Claude Code sandbox**

Where your HTTP proxy lives decides how you connect Claude Code to it. A proxy on a different machine calls for the `HTTPS_PROXY` environment variable. A proxy on a local TCP port, such as 8080, is configured by giving that port number to the setting `sandbox.network.httpProxyPort`:

```json
{"sandbox": {"network": {"httpProxyPort": 8080}}}
```

Leaving the port key out is the default, and Claude Code then runs its built-in proxy for the sandbox's HTTP traffic.